**What does the last response look like when Claude's tool-calling code is done?**

With programmatic tool calling on the Claude API, where Claude's code calls your tools in a code execution container, the final response opens with a `code_execution_tool_result` block. Its `tool_use_id` points to the `server_tool_use` block that started the code run, such as `srvtoolu_abc123`. Claude's written answer comes next as a `text` block, and `stop_reason` is `"end_turn"`. An example with shortened strings:

```json
{
  "content": [
    {
      "type": "code_execution_tool_result",
      "tool_use_id": "srvtoolu_abc123",
      "content": {
        "type": "code_execution_result",
        "stdout": "Top 5 customers: ...",
        "stderr": "",
        "return_code": 0,
        "content": []
      }
    },
    { "type": "text", "text": "I've analyzed the purchase history from last quarter." }
  ],
  "stop_reason": "end_turn"
}
```